A staff engineer at a mapping company has inherited an enormous codebase that leadership wants moved to a different programming language. Rewriting it by hand looks out of reach, and he wants a method to follow and an example at a comparable size.

Anthropic's July 16, 2026 article "How Anthropic runs large-scale code migrations with Claude Code" offers both. It is a step-by-step guide to running large code migrations with AI agents. It also includes Bun's million-line Zig-to-Rust port, in which code was moved from the Zig programming language to Rust. That case matches the kind of job the engineer faces, a change of language across a very large body of code. He can work through the guide's steps while planning his own migration with Claude Code and point to Bun's port when colleagues ask whether AI agents have been used on a migration of a million lines.